**Checking that a Claude Code proxy or gateway took effect**

After you set `HTTPS_PROXY` for a corporate proxy or `ANTHROPIC_BASE_URL` for an LLM gateway, you will want to know whether Claude Code picked up the value. Three details answer that question: the proxy the session goes through, the base URL it sends requests to, and the provider it is using. All three are visible from within a Claude Code session when you enter the `/status` command.